`CLAUDE_CODE_SKIP_FAST_MODE_ORG_CHECK=1` makes Claude Code skip its fast mode availability check entirely. Use it behind a gateway when "Fast mode has been disabled by your organization" appears although the organization has fast mode enabled. It covers two causes: authenticating with `ANTHROPIC_AUTH_TOKEN` alone (no claude.ai login, API key or cached successful check), and a proxy that intercepts the check and answers with its own page. `CLAUDE_CODE_SKIP_FAST_MODE_NETWORK_ERRORS` doesn't apply to either one. The effect is client-side only, and the API can still reject fast mode requests.

```bash
export CLAUDE_CODE_SKIP_FAST_MODE_ORG_CHECK=1
```